**Troubleshooting: token estimates for Claude prompts come out too low**

**Symptom.** A TypeScript application estimates the token size of its prompts before sending them to a Claude model, and the estimates fall short of Claude's own counts. The gap is noticeable on ordinary English prose and much wider on code samples or text in other languages.

**Likely cause.** The estimate comes from `tiktoken`. That tokenizer belongs to OpenAI and should not be applied to Claude. Its undercount of Claude tokens runs to roughly 15-20% on typical text and grows well beyond that for code and non-English input, which matches the pattern above.

**Confirm it.** Get an accurate figure for a sample file from the Claude API's `count_tokens` endpoint. The `ant` command-line tool does this without any application code, referencing the file with an `@` path and selecting the count with `--transform input_tokens`:

```sh
ant messages count-tokens --model claude-opus-5-6 \
  --message '{role: user, content: "@./CLAUDE.md"}' \
  --transform input_tokens -r
```

Compare the result with the application's estimate for the same file.

**Fix.** Replace the estimator with a call through the Anthropic TypeScript SDK, where `client` is the SDK client and `model` and `messages` describe the input to be measured:

```typescript
const resp = await client.messages.countTokens({model, messages});
console.log(resp.input_tokens);
```